**Q: If an admin only disables our Claude Desktop deployment configuration without editing anything, does the version number stay the same?**

No, it goes up. In the Compliance API activity `claude_desktop_deployment_configuration_updated` (from `GET /v1/compliance/activities`), `version` is the configuration's version number after the update. It starts at 1 and increases by one each time the content or the status changes, so a switch from active to disabled also increments it. The `status` field shows the state after the update and takes one of three values: `"active"`, meaning that the configuration is delivered to members' desktop apps, `"disabled"`, or `"unspecified"`. For example, disabling an active configuration at version 3 yields version 4 with `status` set to `"disabled"`.